**Programmatic Tool Calling moves data processing into code**

Programmatic Tool Calling (PTC) on the Claude API lets Claude write code that calls tools inside the Code Execution environment, so large tool results can be processed there before they reach the context window. The Claude Cookbook expense example (November 24, 2025) showed the work PTC is designed to take over. With regular tool calling, `claude-sonnet-4-6` picked out each engineer's approved travel expenses, added them line by line in its text reply and compared each total with the budget. For Bob Martinez it wrote $180.16 + $10.07 + $20.76 = $210.99 against a $5,000 budget.